**Q: If I'm a support agent, what does Amazon Q in Connect do for me while I'm helping a customer?**

Amazon Q in Connect, Amazon Connect's customer service assistant, uses Claude to help agents in four ways, according to Anthropic's case study. It gives real-time AI assistance for handling complex customer inquiries. It searches documentation automatically and surfaces the relevant information. It suggests responses based on the customer's context and history. It also recommends actions for the agent to take. The documentation search relates to a problem that the case study describes: agents spend significant time searching through documentation and disparate applications while customers wait for answers.